**Which kinds of context are unsafe in `system` if I want Claude Fable 5.2 to keep its earlier reasoning?**

Anything that varies by session or by request. Preserved thinking on the Claude API checks each `thinking` block against the `system` prompt and the messages before it, so keep these out of both `system` and the opening message: date and time, the user or account line, working directory, environment, instruction files only you control, feature flags, and model and client version.

State them once in the first user turn, or in a `role: "system"` message appended after it. From then on, append only what changed:

```json
{"role": "system", "content": "Primary working directory: /repo/worktrees/x (was /repo)"}
```

Never go back and update the original announcement, since that edits a message already sent.